# Pairing Session: Why Did the Edit Bounce?

Two developers are reading failed edits from their handler for the Claude API memory tool (`memory_20250818`), the client-side tool through which Claude requests changes to files under `/memories`.

**Ines:** Why are there two commands for changing part of a file?

**Raj:** They locate the spot differently. `str_replace` searches for the text in `old_str`, which has to match verbatim and occur exactly once. `insert` goes to a position given by `insert_line`.

**Ines:** This first failure had `old_str` set to `Status: open`, and the file says that on lines 3 and 8.

**Raj:** That is the duplicate case. The recommended reply lists the lines:

```text
No replacement was performed. Multiple occurrences of old_str `Status: open` in lines: 3, 8. Please ensure it is unique
```

Zero matches gets different wording:

```text
No replacement was performed, old_str `Status: Open` did not appear verbatim in /memories/bugs.txt.
```

**Ines:** The next one inserts at line 20 of a 12-line file.

**Raj:** We report the permitted range:

```text
Error: Invalid `insert_line` parameter: 20. It should be within the range of lines of the file: [0, 12]
```

**Ines:** And if the file isn't there?

**Raj:** `insert` answers `Error: The path {path} does not exist`. `str_replace` uses the longer `Error: The path {path} does not exist. Please provide a valid path.`

**Ines:** Our handler crashed when the path was `/memories/archive`, a folder.

**Raj:** Both commands should treat a directory as a "file does not exist" error. We put the message in the tool result's `content` and set `is_error` to `true`.